Inside the Claude for Foundation Models repository, `Examples/ClaudeExample` is a full working program for this beta Swift package, which makes Claude available through Apple's Foundation Models framework. It is a command-line target: when run, it streams one chat turn to the terminal. Adding `--search` switches on server-side web search for that turn. A macOS 27 host is required to run it.